# Questions and answers: `toolResult()` and the computer toolset in TypeScript

In these answers, `desktop` is an instance of your subclass of `BetaAbstractComputerToolset20260801`, the beta class in the Anthropic TypeScript SDK that serves `computer_toolset_20260801`.

**Can the driver be used without the tool runner?**
Yes. Include `desktop.toJSON()` in the `tools` of `client.beta.messages.create()`, and pass each computer `tool_use` block in the reply to `desktop.toolResult(toolUse)`. A block is a computer action when its `toolset_name` matches `desktop.toolsetName`.

**What does `toolResult()` give back when an action fails or is refused?**
It returns a result marked `is_error`. From that point your loop must not execute the later computer actions of the same turn.

**May the skipped actions go unanswered?**
No. Each skipped `tool_use` needs a result, with `tool_use_id` set to the block's `id` and `toolset_name` copied from the block:

```ts
{ type: 'tool_result', tool_use_id, toolset_name, is_error: true,
  content: 'Not executed: an earlier computer action in this turn failed.' }
```

**Is an API call required to try a tool?**
It isn't. A hand-built `BetaToolUseBlock` can be passed to `toolResult()`:

```ts
await desktop.toolResult({
  type: 'tool_use', id: 'toolu_1', toolset_name: 'computer',
  name: 'left_click', input: { coordinate: [640, 360] },
});
```

**Which tools can the subclass implement?**
For the keyboard there are `key`, `hold_key` and `type`, whose method is spelled `type_`. For the pointer there are `cursor_position`, `mouse_move`, `left_mouse_down`, `left_mouse_up`, `left_click`, `left_click_drag`, `right_click`, `middle_click`, `double_click`, `triple_click` and `scroll`. The rest are `wait`, `screenshot` and `zoom`.

**Where is the shape of `input` defined?**
Each tool's input, which is what the model sent, has a type named `BetaComputer<Tool>Input` in `@anthropic-ai/sdk/resources/beta`, such as `BetaComputerTypeInput`. The doc comment on that type is the tool's contract.